**"Control" in the Claude for Financial Advisors CLA means owning more than half the shares, correct?**

Not quite. The share threshold in the Individual Contributor License Agreement (CLA) v2.2 for Anthropic's Claude for Financial Advisors project is fifty percent (50%) or more of the outstanding shares, so exactly half qualifies. Share ownership is also only one of three alternatives. Control can instead be the power, direct or indirect, to cause the direction or management of an entity, whether by contract or otherwise, or it can be beneficial ownership of the entity. The agreement uses this definition to decide which related legal entities are treated as a single Contributor.